**Q: I figured edits to a live Claude Linked billing app sit in a queue until Anthropic signs off. Can I save our new name now and have it appear after approval?**

No, the change isn't held back. An edit to a live Linked billing app (Claude Platform OAuth beta) applies the moment the Claude Console saves it, so customers will see the new name while Anthropic's review is still under way. Save it only when you're ready for it to be visible.

During that review, the app's status shows **In review**. Once it ends, Anthropic usually emails the outcome to the person who saved the change.